**Four qualities of generated frontend code**

Context-aware implementation, high-impact animations and visual details, distinctive typography and color palettes, and bold aesthetic choices are the four qualities that one Anthropic plugin attributes to the frontend code it creates. Its README also calls that code production-ready. The plugin making these claims is the Frontend Design plugin, stored as `frontend-design` among Anthropic's internal plugins in the `/plugins` folder of the `claude-plugins-official` repository.